**A paid subscription that isn't being used**

Amara, a graduate researcher, has an active Claude subscription and signed in to Claude Code last month. Today, inside an old lab project, Claude Code says her key belongs to a disabled organization. She doesn't recall giving it any key.

The explanation is in her environment. If `ANTHROPIC_API_KEY` is exported in a shell profile or loaded from a `.env` file, Claude Code's requests can use that key in place of an active subscription. Tools such as direnv, dotenv shell plugins, and IDE terminals can load a stale key from a project's `.env` file without her setting it explicitly.

She checks the same shell for the variable:

```bash
env | grep ANTHROPIC
```

In PowerShell, the equivalent is `Get-ChildItem Env:ANTHROPIC*`. Running `/status` inside Claude Code confirms which authentication method is active.